To control which domains a sandboxed process can reach, Anthropic placed a proxy server outside the sandbox and made a unix domain socket to that proxy the only route to the internet. When a process requests a new domain, the proxy handles the user's confirmation. Specific domains can be permitted or denied through configuration, and the proxy itself can be customized to apply arbitrary rules to outgoing traffic. This mechanism is the network isolation of Claude Code's sandboxed bash tool, introduced on October 8, 2025.